Sailors ask a harbor app about tides, and Claude thinks before calling a tide-table tool. The developer assumes that the answer Claude just wrote is stored for reuse as soon as it arrives.

Prompt caching on the Claude API stores a request's own content, not the response it produces. Here is the second request of the loop, where `cache=True` is shorthand for the cache breakpoint:

```text
Request 2:
User: ["When is high tide tonight?"],
Assistant: [thinking_block_1] + [tool_use block 1],
User: [tool_result_1, cache=True]
Response: [thinking_block_2] + [text block 2]
```

The cache holds the user message, `thinking_block_1`, `tool_use` block 1 and `tool_result_1`. It does not hold `thinking_block_2` or `text block 2`, which were generated in reply. Those become request content only when a third request sends them back, and whether earlier thinking survives the sailor's text reply depends on the model.